A wedding-planning assistant talks with the same couple for months. To keep the guest count and venue in view, its developer periodically slipped a reminder in as the opening of Claude's own reply. That is a prefill, and as the last assistant turn it draws a 400 error from Claude 4.6 and later models and Claude Mythos Preview.

For very long conversations on the Claude API, the reminder belongs in the user turn instead:

```text
Reminder: 120 guests, lakeside venue, vegetarian menu.
```

If the assistant grows into a more complex agentic system, two other ways of refreshing (hydrating) context are worth considering. One is to do it during context compaction. The other is to keep the details in a tool and expose it, or encourage its use, based on a heuristic such as the number of turns.